**What primary key should my Activity Feed table use, and do I need to care about conflicts on insert?**

Use the activity `id` field, and expect conflicts. The Activity Feed of Anthropic's Compliance API is at-least-once, not exactly-once. A correctly paginated traversal returns every activity, but an activity can arrive more than once.

The case to plan for is a retry after a partial failure. Suppose your worker stores two pages, crashes before saving its cursor (the saved pagination position), and restarts from the old cursor. The feed can re-deliver activities that are already in your table. Deduplicating on `id` removes those repeats, for instance by skipping any row whose `id` is already stored.